The litigation-legal plugin in Anthropic's claude-for-legal repository keeps the canonical statement of its two record-fidelity rules in the shared guardrails of its `CLAUDE.md` file. One rule says verbatim quotes from the record must be verbatim, and the other says pinpoint cites must support the whole proposition. The `brief-section-drafter` skill repeats both, explaining that it is the most common place the rule gets tested.